Settings > Import in Claude Desktop gained skills and local MCP servers in v2.31226.0 (2026-10-08), in places where importing the computer's third-party history is on. The two kinds of item were handled differently. Skills saved in Claude (third-party) uploaded to the user's own skills automatically. Local MCP servers could be added and started after the user confirmed the command and settings that each one runs with.